For a moving-company quote finder, a developer starts a string template that appends "you are on tab 1" to each result. The template isn't needed: with the browser use tool (`browser_toolset_20260801`), the API writes that summary. Return your text and a `browser_state` block (your structured list of open tabs) in the same result, and the API adds a footer after a blank line:

```text
Tab Context:
- Executed on tab_id: tab-1
- Available tabs:
  • tab_id tab-1: "Documentation" (https://example.com/docs)
  • tab_id tab-2: "Pricing" (https://example.com/pricing)
```

`Executed on` identifies where the call ran: the `tab_id` in its input if there was one, and the active tab otherwise. The list gives IDs, titles and URLs, and unlike `list_tabs` output it has no `(current)` marker. Don't append this text yourself. A `zoom` result never gets the footer, and unchanged state isn't repeated.